**Correct way to check `allowedCallers` in PHP SDK v1?**

*Just need the snippet. The tool is `CodeExecutionTool20250825`, built with an enum case.*

Put `->value` on the case you are looking for:

```php
$tool = CodeExecutionTool20250825::with(allowedCallers: [AllowedCaller::DIRECT]);

in_array(AllowedCaller::DIRECT->value, $tool->allowedCallers, true);
```

In v1 of the Claude API PHP SDK (API version `2026-10-21`), `with()` still accepts the case `AllowedCaller::DIRECT`, but the property holds that case's value when you read it back. The older form, `in_array(AllowedCaller::DIRECT, $tool->allowedCallers, true)`, searches for the case itself, so it now returns false without raising an exception. Use the same `->value` comparison for other enum-typed properties that you fill through `with()` or a setter and later inspect.